"How to Apply These Terms to Your New Programs" is the appendix that follows the terms and conditions of the GNU General Public License v3.0. It advises that attaching the license notices to the start of each source file is safest, as this most effectively states the exclusion of warranty. Every file should have at least the "copyright" line and a pointer to where the full notice is found. Authors should also add how to contact them by electronic and paper mail. The appendix appears in THIRD_PARTY_NOTICES.md in anthropics/skills.